Claude Desktop v5.11492.0 (2026-11-12) listed five new managed configuration keys under their MDM names: `remoteFileDownloads` (beta, an enum for SSH and WSL file downloads), `autoModeClassifierModel` (string), `builtinBrowserClientCertificateHosts` (string array), `enforceConsoleSignInOrgList` (boolean, enforcing Required organization for Claude Console sign-in) and `deploymentLogo` (string). Versions 5.1231.0 and later already read `remoteFileDownloads`; it was new only to the configuration reference. The equivalent JSON shape, with placeholders for values, was:

```json
{
  "codeSurface": {
    "remoteFileDownloads": "<all|limited|none>"
  },
  "workspace": {
    "autoModeClassifierModel": "<string>"
  },
  "builtinBrowser": {
    "clientCertificateHosts": ["<string>"]
  },
  "authentication": {
    "enforceConsoleSignInOrgList": "<boolean>"
  },
  "appearance": {
    "deploymentLogo": "<string>"
  }
}
```